The xTiles plugin for Claude, according to its listing in the Claude marketplace, turns any conversation into what the listing calls "a living xTiles project". Four things are named as the content of that project: the next move, decisions, risks and open questions. The listing describes the project as "always up to date". These claims come from the plugin's own description at claude.com/marketplace/plugins/xtiles.